A general counsel has budget approval to bring an AI assistant into her department and is unsure whether to hand it to everyone at once or start small. Anthropic's guide "Claude for the legal industry" says that most successful Claude rollouts in legal organizations follow a three-step sequence, which Anthropic's recommended Claude Cowork adoption playbook maps out as three phases. First, the team lays the foundation for a pilot program. Second, it runs a pilot with a focused practice group. Third, it scales out to the rest of the legal department or firm. Following that roadmap, she would prepare access and connectors before anyone starts, test Claude with one group on real work, and only then extend what worked to the remaining lawyers.